To record a walkthrough video, the marketer for a birdwatching-log service needs Claude's account-creation prompt on screen. She connected the service last month and signed in, and now the prompt won't show.

That is expected for sign-up from your connector, a feature in the beta of signing in with Claude. Claude displays no **Continue with Claude** dialog box to a person who already has the connector and has completed sign-in to the product. To see it again, she removes the connector and adds it again.

Two other situations also hide the dialog box. One is a person who added the server as a custom connector. The other is a connector whose button reads **Reconnect** or **Re-authorize**, which can happen after a failed connection, for example.